**I've used the get-controller, add-listener approach for audio in the Zoom Windows Meeting SDK. I assume breakout rooms and polling work differently?**

They work the same way, according to the `zoom-meeting-sdk-windows` skill in the partner-built Zoom plugin from Anthropic's knowledge-work-plugins repository. The skill says the pattern holds for all 35+ features: get the singleton controller with `meetingService->Get[Feature]Controller()`, implement an `I[Feature]Event` listener, and register it with `controller->SetEvent(listener)`. The features it names are audio, video, chat, recording, participants, screen sharing, breakout rooms, webinars, Q&A, polling and whiteboard, plus 20+ more. Both breakout rooms and polling are on that list.